Search results are not added to the block that holds the query when the Claude Messages API streams a web search. The call occupies a `server_tool_use` content block, and the results follow in a block of their own. In an example stream from `claude-opus-5-6`, the call at index 1 had the `id` `srvtoolu_014hJH82Qum7Td6UV8gDXThB`, and the block at index 2 repeated that value in `tool_use_id`. A client matches results to a call by comparing those two fields. The results block has the type `web_search_tool_result`.